Is a second hello, a renegotiation, or a re-keying a defect? Only when the protocol forbids repeating it. Where a transition is permitted just once and the implementation accepts it again, code meant for a single run is re-entered. The same concern applies when transition messages are accepted in a sequence the protocol disallows. Both cases fall under "out-of-order and repeated transitions", a gap shape in the early reachability audit of the attack-surface-analysis skill in the Claude Security plugin for Claude Code.